**My notes say the current Claude lineup to migrate to is just three names: Opus, Sonnet and Haiku. Is that list still complete?**

That list is missing two models. Anthropic's migration guides for the latest Claude models cover five:

- Claude Fable 5.2
- Claude Mythos 5.2
- Claude Opus 5.6
- Claude Sonnet 5.6
- Claude Haiku 5.5

Update the version numbers in your notes as well, since they differ across the lineup: Fable and Mythos are at 5.2, Opus and Sonnet at 5.6, and Haiku at 5.5. The five models map to four guides in the Claude Platform documentation, because Fable 5.2 and Mythos 5.2 are handled together. All of the guides address moving from previous Claude versions.